**Q: I'm new to MCP sampling. When the model asks to run one of my server's tools, what does that request look like?**

It arrives as a `ToolUseContent` block, a content type that SEP-1577 (Sampling With Tools, created 2025-09-30) defined for Model Context Protocol sampling. It is carried in assistant messages:

```typescript
interface ToolUseContent {
  type: "tool_use";
  name: string;
  id: string;
  input: object;
}
```

All four fields are required. `name` identifies the tool, `input` is an object holding its input, and `id` identifies the call so that the result can be matched to it. Your server calls the tool itself, then sends `sampling/createMessage` again with the result. SEP-1577 is a Final historical record, so confirm the shape against the current MCP specification.